**Email: asking a colleague to act as the test approver**

**Subject:** Can you approve our app as the pretend customer?

Hi Dana,

We're adding Linked billing, a beta feature of the Claude API, and I need your help for the dry run. Here is how it works: a customer approves our OAuth app one time, and that connects their Claude organization to a user profile, which is our record for that customer. From then on our servers send requests as our own operator service account, name the profile, and the customer's organization is billed.

Three things have to exist before we can try it:

1. **The app.** Ours now has client authentication, an operator service account and a default workspace.
2. **A test customer.** This is a second Claude organization of ours, kept apart from the main one so that we can see which of the two pays. It has to pay Anthropic directly, either through invoiced billing or with credit that can pay for these requests. Could you confirm which applies?
3. **A test user.** I'm hoping that's you. The approver needs the Admin or Billing role in the test organization.

Please send me the email address that you use for Claude. Our app isn't live yet, and until it is, only people on its **Test users** list are able to link it, so I have to add your address first.

For your planning: Claude Platform OAuth is prerelease Beta Service software under our agreement with Anthropic (such as the Commercial Terms of Service) and the Service Specific Terms. Endpoints, parameters and behavior can change during the beta, and it might not be suitable for production use, so we may ask you to repeat the test later.

Thanks,
Wen